Adding `message.Validate()` after every Claude API call gets repetitive in a C# codebase with many call sites. That method checks one response for being completely well-typed, a check that the Anthropic C# SDK skips by default. The alternative is to ask for the upfront check once, at the point where the `AnthropicClient` is created. The option that does this is `ResponseValidation`:

```csharp
using Anthropic;

AnthropicClient client = new() { ResponseValidation = true };
```